**Three sets of names for Zoom credentials**

A developer reading Zoom's current documentation for its Scribe transcription service will meet three different pairs of credential labels. In the quickstart code they appear as `ZOOM_API_KEY` / `ZOOM_API_SECRET`. On the Build-platform credentials page they read `SDK key` / `SDK secret`, while the auth page for AI Services says `API key` / `API secret`. This inconsistency is catalogued under the heading "Naming Drift in Docs" by the Scribe skill, which ships in the partner-built Zoom plugin for Claude in the anthropics/knowledge-work-plugins repository.